Gareth's company bought Claude Enterprise through AWS Marketplace. As CTO, he wants to trial continuous vulnerability scanning cheaply, and he heard there is free usage. His plan is a light first month, saving the remainder for one large scan later.

He is thinking of the Claude Security launch offer. Claude Security is in beta for Enterprise plans, and Claude Enterprise organizations are eligible for the offer, including those that purchased through AWS Marketplace. It gives up to $25,000 in promotional credits for Claude Security usage in each of two consecutive months, through December 31, 2026. Each month runs from the organization's start date to the same date the following month.

Saving up does not work, because unused credits from a month don't carry over. If Gareth uses $5,000 in month one, month two still offers at most $25,000.